Product designers at a bicycle manufacturer share specification sheets with Claude all day. The company's files already carry labels from Microsoft Purview, and an IT developer has been asking designers to note in a spreadsheet which label each uploaded sheet had. The spreadsheet is rarely current.

Claude Platform's Compliance API covers this. Its Activity Feed shows the Microsoft Purview sensitivity labels (MIP labels) of files that members upload to a chat or project. The developer reads the feed at `GET /v1/compliance/activities` with a Compliance Access Key or Admin API key that carries the `read:compliance_activities` scope.

Two limits shape the replacement report. Recording begins when the Compliance API is first enabled for the organization, and earlier activity is not backfilled. File activities also leave out the file's name, although they carry type-specific fields such as `claude_file_id`.